**Q: Our live Claude Linked billing app has a change under review. If I make a second edit, which version does Anthropic look at?**

Anthropic reviews the app as you last edited it, since the new change replaces what was under review. A live app with a pending change follows the same rules as any app in **Testing**, **In review**, or **Not approved**: edit the **Appearance** or **Settings** tab in the Claude Console and click **Save changes**. No dialog asks for confirmation, and the status stays what it was. While **In review**, the homepage and non-local redirect URIs must already be on proven domains, or the edit is refused. Linked billing is part of Claude Platform OAuth, in beta.